**Q: My plugin only has skills in it, so should the Agent SDK path point at `my-plugin/skills`?**

Point it one level higher. The path you give the Claude Agent SDK should be the plugin's root directory, which is the parent of `skills/`, `agents/`, `hooks/`, `commands/`, or `.claude-plugin/`. If your skills sit in `./my-plugin/skills/`, the root is `./my-plugin`, and that is the value to pass. The same goes for `.claude-plugin/`: pass the folder that contains it. In the Python Agent SDK:

```python
from claude_agent_sdk import ClaudeAgentOptions

options = ClaudeAgentOptions(
    plugins=[{"type": "local", "path": "./my-plugin"}]
)
```

The rule is the same in the TypeScript Agent SDK, and it holds whether the path is relative or absolute.